Someone building an invoicing tool sends a mix of scans and text exports to the Claude API from shell scripts. She wrote a helper that guesses which files need base64 encoding, and she also has a few unusual files whose encoding she wants to choose herself.

The `ant` CLI covers both needs through file references, the `@`-prefixed paths that place a file's contents in a request field. With an ordinary reference such as `"@./scan.pdf"`, the CLI detects what type of file it is and applies base64 to binary files automatically, so her helper is unnecessary.

For the unusual files, two prefixes override the detection. `@file://` forces the contents to be sent as plain text, and `@data://` forces base64. She keeps the plain `@` for everyday files and uses these prefixes only where a specific encoding matters.